Players of a chess coaching app review long games with Claude, and the app saves Claude's reasoning after every reply. Its sizing script adds all of that saved reasoning to the total, and the developer wonders whether old reasoning really takes up room in the next request.

The Claude API's token counting endpoint (`messages/count_tokens`) answers this per model. Reasoning travels in thinking blocks, which are `thinking` content blocks inside assistant messages. Blocks from previous assistant turns count toward input tokens on models that keep all prior turns. On models that keep only the last turn, the API strips them, and they are not counted. Thinking in the current assistant turn does count.

In place of the script, the developer sends the full history, thinking blocks included, with the intended `model` ID and reads `input_tokens`. That number is an estimate and can differ slightly from actual usage.